A junior developer at a design agency, Tomás, is scripting a lookup of one team's group in the Claude API. His first draft puts the words "Engineering Team" at the end of the URL, since that is what everyone calls the group.

The Get Compliance Group endpoint, `GET /v1/compliance/groups/{group_id}`, identifies a group differently. Its only path parameter is `group_id`, a string holding the group's tagged ID, which looks like `rbac_group_abc123`. The readable name is something the endpoint returns, in the `name` field of the response.

Tomás stores the tagged ID in a variable and lets the shell place it in the path:

```bash
GROUP_ID=rbac_group_abc123
curl https://api.anthropic.com/v1/compliance/groups/$GROUP_ID \
    -H 'anthropic-version: 2026-10-21' \
    -H "Authorization: Bearer $ANTHROPIC_COMPLIANCE_API_KEY"
```